**The "multiple restore points" pattern**

"Multiple restore points" is a Claude Agent SDK file checkpointing pattern, usable in Python and TypeScript, that appends every checkpoint UUID to an array along with metadata. A checkpoint UUID belongs to the user message of a prompt that starts a turn. Once the session completes, you resume it and rewind to whichever stored checkpoint you choose, so you aren't limited to going all the way back. A TypeScript entry can look like this:

```typescript
interface Checkpoint {
  id: string;
  description: string;
  timestamp: Date;
}
```